**I assumed the Managed Agents event stream only works with the newest Opus. Could a cheaper worker run on Haiku or an older Sonnet?**

It isn't limited to one Opus model. The Claude Managed Agents session event stream (beta) supports these model IDs:

- **Haiku:** `claude-haiku-5-5`, `claude-haiku-4-5-20251001`
- **Sonnet:** `claude-sonnet-5-6`, `claude-sonnet-5-5`, `claude-sonnet-5`, `claude-sonnet-4-6`
- **Opus:** `claude-opus-5-6`, `claude-opus-5-5`, `claude-opus-5`, `claude-opus-4-8`, `claude-opus-4-7`, `claude-opus-4-6`, `claude-opus-4-5-20251101`
- **Fable:** `claude-fable-5-2`, `claude-fable-5-1`, `claude-fable-5`
- **Mythos:** `claude-mythos-5-2`, `claude-mythos-5-1`, `claude-mythos-5`, `claude-mythos-preview`

For your worker, `claude-haiku-5-5` and `claude-haiku-4-5-20251001` both qualify, and `claude-sonnet-4-6` is the oldest-numbered Sonnet on the list. Note that two IDs carry a date suffix: `claude-haiku-4-5-20251001` and `claude-opus-4-5-20251101`.